**Giving Claude Code more time on a slow network or proxy**

Each request attempt in Claude Code gets 600000 milliseconds, or ten minutes, for the response headers to come back. On a slow network or behind a slow proxy, you can extend that window by increasing `API_TIMEOUT_MS`. The timer concerns only the wait for headers, so a streaming response that continues afterward isn't cut off by it.

```bash
export API_TIMEOUT_MS=1200000
```